A partner manager, Olu, is about to tell a vendor whether the company will sponsor their conference. He has an answer from Claude in Slack, but he is reluctant to pass it along without seeing where it came from, so he usually searches the shared drive himself afterward.

In Claude Tag, the fix is one extra clause in the question: ask which doc says so.

```text
@Claude a vendor asked us to sponsor their conference. What's our sponsorship policy, and which doc says so?
```

Asking for the doc keeps the answer checkable, since Olu can open what Claude read and compare it with the reply. Policy answers come through a knowledge and docs connection, meaning the channel's link to a tool such as Google Drive, Notion or Confluence, and they depend on the policy being written in the team's connected docs. The answer appears in the thread where he asked.